**Quick sanity check after an Agent Skills call, before I write any parsing code?**

Print two values from the Claude Messages API response: the stop reason and the count of content blocks. In the Python SDK, where `response` is what `client.messages.create` returned for a request with a Skill in `container.skills` and the code execution tool in `tools`, one line does it:

```python
print(f"stop_reason={response.stop_reason}, blocks={len(response.content)}")
```

`response.stop_reason` gives the stop reason, and `len(response.content)` tells you how many content blocks came back. That line is only a first look and doesn't retrieve the document. For the file itself, extract the file ID from the `bash_code_execution_tool_result` block and download it with the Files API.